Passing schema validation did not guarantee that Claude Desktop would keep a local MCP server entry. From the release of 2026-11-12, v5.11492.0, a local (`stdio`) entry failed the published bootstrap schemas when it had neither `command` nor `platformOverrides`. The contents of `platformOverrides` went unexamined by those schemas, so the app could still drop an entry that they accepted. These entries live in the `managedMcpServers` configuration key.